**Choosing a gateway for Claude Code and the format it must speak**

An organization that wants Claude Code's requests to pass through an LLM gateway has two broad options. It can use the Claude apps gateway, which is Anthropic's self-hosted gateway, or it can run a different gateway product of its own and put Claude Code behind that. The Claude apps gateway serves its own endpoint reference at `GET /protocol`, which covers its sign-in, inference, managed settings, model discovery, and telemetry endpoints.

Any gateway has to expose at least one API format that Claude Code clients can call. Three are available:

| If the gateway speaks | Claude Code selects it with |
| :- | :- |
| Anthropic Messages | `ANTHROPIC_BASE_URL` |
| Amazon Bedrock InvokeModel | `ANTHROPIC_BEDROCK_BASE_URL` with `CLAUDE_CODE_USE_BEDROCK=1` |
| Google Cloud's Agent Platform rawPredict | `ANTHROPIC_VERTEX_BASE_URL` with `CLAUDE_CODE_USE_VERTEX=1` |

Google Cloud's Agent Platform was formerly Vertex AI, and its variable names keep the `VERTEX` spelling.

An Anthropic-format gateway implements the Messages API. It serves `/v1/messages` and may also serve `/v1/messages/count_tokens`. It forwards the `anthropic-beta` and `anthropic-version` request headers unchanged, along with `Authorization` when a claude.ai login authenticates the request to Anthropic.

Microsoft Foundry and the Claude Platform on AWS also implement the Anthropic Messages format. Claude Code reaches them through `ANTHROPIC_FOUNDRY_BASE_URL` and `ANTHROPIC_AWS_BASE_URL`, and a gateway placed in front of either one follows the Anthropic Messages requirements. A gateway fronting the Claude Platform on AWS must additionally forward the `anthropic-workspace-id` header, because that platform requires it on every request.